**Using a no-code editor's features through Claude**

People who build projects in WeWeb's no-code editor can work on those projects using Claude. The Claude marketplace carries a plugin for this purpose, and its listing claims that all of the editor's features become usable through Claude by way of what it calls WeWeb MCP. The plugin is named WeWeb, and its marketplace page is claude.com/marketplace/plugins/weweb.